A developer runs a regional events finder on Claude Managed Agents (beta, header `managed-agents-2026-04-01`). The agent's web settings were accepted last month, yet today a session went quiet before its first lookup, and the developer's code sat waiting for another attempt that never came.

Acceptance at creation time is not the last check. A Managed Agents session validates the configuration of the built-in `web_search` and `web_fetch` tools again when it first initializes the tool. That configuration includes settings such as `allowed_domains` (the only hosts the tool can reach) and `user_location` (which localizes search results). If a setting that passed earlier is no longer valid at that moment, the session emits a `session.error` event and returns to `idle`. It does not retry. The application should therefore watch for `session.error` and treat it as a signal to correct the setting, since waiting will not restart the work.